Keys that an organization delivers to Claude Code through a per-user Windows policy stop being the policy in force when new Claude Code managed settings arrive, because the new settings replace it. An administrator adding a key for Claude Desktop on third-party (3P) handles this side effect ahead of deployment by carrying the still-needed keys over to the new settings. The per-user policy to copy from is the one deployed under `HKCU\SOFTWARE\Policies\ClaudeCode`.